A large Claude Managed Agents memory store (public beta) need not be listed whole. A listing can be confined to one branch of the path tree, and the walk through that tree can be bounded. When choosing the branch, a trailing slash keeps similarly named neighbors out, so `"/notes/"` picks up `/notes/a.md` while `/notes_backup/old.md` stays excluded. On the Python SDK's `client.beta.memory_stores.memories.list` call, the branch is set with `path_prefix` and the bound on the walk with `depth`.